The head of a three-person animation studio, Gareth, keeps one spreadsheet where notes on why a short film matters are mixed with notes on what it takes to produce. Team meetings about using AI slide between the two topics and settle neither.

Claude Academy's AI Fluency for Creative Work course treats these as two questions with two partner tools. The Creative Value Lens describes what a creative work is for, using three dimensions: Creative Expression, Human Connection, and Distinctiveness. The Production Lens describes what the work costs to make. The course introduces the Creative Value Lens first and the Production Lens in the next lesson. Gareth can follow the same order, starting with what the film is for under the Creative Value Lens and moving to the Production Lens lesson when the team turns to the cost of making it.